**Finding the date for each charge**

Kenji, a data engineer, is charting daily Claude API spending. He has JSON back from Anthropic, but he was looking for a date beside each charge and reading it from the wrong level. In the Usage & Cost Admin API, a `cost_report` response is nested. Its `data` array holds time buckets, each covering one slice of the requested period. A bucket has a `starting_at` timestamp, whose first 10 characters give the date, and a `results` list. Entries in `results` include `amount`, `currency`, `workspace_id` and `description`. Kenji therefore loops twice, taking the date from the bucket and the cost details from each result. In this Python code, `response` is the parsed JSON:

```python
for bucket in response.get("data", []):
    date = bucket["starting_at"][:10]
    for result in bucket["results"]:
        print(date, result.get("workspace_id"), result.get("description", ""),
              result.get("currency", "USD"), result.get("amount", 0))
```

The `amount` must be divided by 100 to get US dollars.